**I found an `ant__export` custom tool on one of our Managed Agents agents. Will the sessions we have open break now?**

They won't. Claude Managed Agents (beta) doesn't allow new custom tool names that start with `ant__`, yet a custom tool that already exists might carry that prefix, and sessions that already exist aren't affected by the rule. The trouble comes with the next session you try to start: it is refused with a 400 error if `ant__export` is on the session's agent. The check looks at the agent after any overrides have been applied, so what counts is whether the tool is still there at that point. Rename or remove the tool in the agent's next update.